On a freshly issued laptop, a data analyst named Tomás copies a colleague's working Python script that calls Claude on Amazon Bedrock. It runs fine on her machine, but on his it halts at the very first request with `NoCredentialsError`.

Nothing is wrong with the script. The Bedrock Runtime client, the boto3 object that connects to the service, uses AWS credentials to sign each request it sends, and the new laptop has none set up. Credentials have to exist before the first call is made.

Tomás fixes this by installing the AWS CLI and running:

```
aws configure
```

That command is one option among several; the AWS guide to CLI credentials describes the others. With credentials in place, the client created by `boto3.client("bedrock-runtime", region_name="us-west-2")` has what it needs to sign his requests to Claude.